**Remote Control uploads in Claude Code 2.1.359**

Remote Control is the Claude Code feature that shows a session on the user's other devices. In release 2.1.359 (January 5, 2027) it began uploading the diff of an edit without a whole copy of the edited file. The same release changed the `claude remote-control` command so that it attaches no whole-file git diff for files that git ignores.